Self-hosted sandbox workers are the prebuilt programs that serve a `self_hosted` environment in Claude Managed Agents. They come in two forms: the `ant` CLI worker, started with `ant beta:worker poll` or `ant beta:worker run`, and SDK helpers such as `EnvironmentWorker`. The feature is in beta on both the Claude API and Claude Platform on AWS, and its beta header is `managed-agents-2026-04-01`.